The vendor of a Claude-based voice-of-customer analytics tool gets a question from a client that hosts its own bucket: does the access used to put data in also let anyone take data out?

In the Enterprise Frontier Safeguards (EFS) Amazon S3 setup on Claude Platform, Anthropic writes retained data through the ingest role, whose policy is named `anthropic-ingest`. It has two statements.

`WriteSlabAndMedia` allows `s3:PutObject`, `s3:AbortMultipartUpload` and `s3:ListMultipartUploadParts` under `slab/`, `media/`, `safeguards-data/slab/` and `safeguards-data/media/`. No `s3:GetObject` or object delete action appears in it.

`EncryptThroughS3` allows `kms:GenerateDataKey` and `kms:Decrypt` on the bucket's KMS key, under this condition:

```hcl
Condition = { StringEquals = { "kms:ViaService" = local.s3_via_service } }
```

`local.s3_via_service` names the S3 service in the bucket's region, so the role can use the key only through S3. The vendor can point the client to these two statements as the role's full policy.